**The required way to opt out of Anthropic's crawling**

A site owner who wants to opt out of crawling by ClaudeBot, Claude-User or Claude-SearchBot should leave Anthropic able to read the site's crawling directives. Shutting out the IP addresses that these bots use gets in the way of that reading, so the approach may fail to work correctly and may not persistently guarantee the opt-out. The method that Anthropic requires is a change to the site's robots.txt file.